**Reverted the bad deploy, and now different thinking blocks fail**

*A recent release altered our history formatting for Claude Opus 5.5 on the Claude API. We bridged it with `"drop_block"`, then restored the old code and removed the setting. The "bound to a different conversation" 400 is back on newer blocks. Did the revert fail?*

The revert worked as expected. Putting back what your code changed makes the thinking from before the change valid again. Blocks produced since the change now fail the prefix check, which looks at the content preceding each thinking block.

You have two ways forward. Remove the thinking generated since the change, or keep sending `thinking.block_binding.prefix_mismatch_behavior: "drop_block"` with the beta header `anthropic-beta: thinking-binding-controls-2026-08-01` on every request in those conversations. Undoing is an option when the change was recent.